**A misstated clause and who bears the consequences**

If a summary produced through the Claude API misstates a term of a sublease agreement, the result could be legal liability for the organization that deployed the tool or for that organization's clients. Teams should work out what errors of this kind would mean legally before going to production. They should also tell readers that the text is AI-generated and calls for review by legal professionals, and the means of doing so is a disclaimer or legal notice.